A museum's technician runs an unattended Windows PC that joins a daily Zoom tour. It should enter with camera and sound off, with nobody there to click anything.

Join-time behavior of this kind is set through the boolean options of `JoinParam4WithoutLogin` in the Zoom Meeting SDK for Windows. The Zoom plugin's Windows reference, in Anthropic's knowledge-work-plugins repository, lists five:

```cpp
bool isVideoOff;                    // Start with video off
bool isAudioOff;                    // Start with audio off
bool isDirectShareDesktop;          // Share desktop directly
bool isAudioAutoConnect;            // Auto-connect to audio
bool isAutoRecording;               // Auto-start recording
```

For the museum PC, setting `isVideoOff` and `isAudioOff` to true makes it start with video and audio off. The remaining flags serve other setups: `isDirectShareDesktop` shares the desktop directly, `isAudioAutoConnect` connects to audio automatically, and `isAutoRecording` starts recording automatically.